"Best Practices for Government: Cyber Defense and Incident Response with Claude," an Anthropic webinar scheduled for January 27, 2027, was announced as showing security analysts how to use Claude in three ways. Analysts can build on their skills, start investigations with more context, and focus on the decisions that need their expertise. Anthropic also said attendees would leave with best practices and actionable takeaways to try with their own teams.